Budget enforcement, in a production harness built from Claude's orchestration mode example, means tracking the total number of subagents launched across the whole session and refusing to exceed a hard cap. Its purpose is to keep a runaway plan from exhausting your quota. The example's `MAX_TOTAL_SUBTASKS` constant limits only how many subtasks the model may queue in a single call to Workflow, the tool that fans work out to parallel subagents.